# Code review: an admin dashboard on the Anthropic Java SDK

The change under review upgrades a dashboard to Anthropic Java SDK 2.75.0 and keeps these lists of API fields to display:

```java
List<String> roleColumns = List.of("name");
List<String> rateLimitColumns = List.of("group_type");
```

**Comment 1: the role column is deprecated.** Version 2.69.0 (2026-10-07) added `display_name` to role-based access control (RBAC) roles and deprecated `name`. RBAC groups and roles had entered the Admin API in 2.67.0 (2026-09-30).

**Comment 2: so is the rate limit column.** In 2.64.0 (2026-09-18), rate limits gained `group` with a `display_name`, and `group_type` was deprecated. Version 2.66.0 (2026-09-28) then added `include_inherited` and `source` to workspace rate limits, so consider them for the workspace view.

Suggested replacement:

```java
List<String> roleColumns = List.of("display_name");
List<String> rateLimitColumns = List.of("group");
```

**Comment 3: the analytics page ignores two fields.** Report pages gained `data_refreshed_at` and `has_more` in 2.74.0 (2026-10-20). Please handle both.

**Comment 4: features now within reach.** None of these block the merge.

- Listing workspaces has accepted `include_default` since 2.69.0.
- Workspace rate-limit updates joined the Admin API in 2.74.0, so the dashboard is no longer limited to showing those limits.
- Version 2.67.0 brought Plugins and Plugin Marketplaces to the Admin API, including removal of a plugin's org-wide installation setting.
- Version 2.75.0, released on the same day as 2.74.0, added organization webhook endpoints.